The Orion plugin for Claude handles follow-ups by turning meeting notes into a clean summary. That summary has clearly identified action items, owners and next steps. Orion gives the purpose as ensuring "nothing is lost between the conversation and the CRM." The CRM that the plugin works with is Redtail, Orion's own, alongside Orion Connect, its portfolio accounting solution.